Long, many-turn sessions are normal for a board-game rules assistant that runs on Claude Sonnet 5, with Claude Opus 5 handling tournament disputes. Most of each request is rulebook text and history already sent before, and the developer wants to know whether the newer versions would change the bill.

The line to check is the cache read, the price that prompt caching charges for previously sent prompt tokens. Claude Sonnet 5.5 charges the same as Claude Sonnet 5 for everything except cache reads, which cost half as much. Claude Opus 5.5 has lower token prices than Claude Opus 5, and the drop is largest for cache reads.

The developer should pull the cache-read share from the assistant's usage records, re-price it with each newer model's own rate, and then test the upgrade on real sessions, because a newer model can raise or lower cost per task.